**Team memo: trying other Claude models for the response-body generator**

Our Python helper asks Claude for a JSON body in the format of an API response. It relies on structured outputs, the Claude API feature meant for that job, in which the response matches a schema we send. Several people want to compare models, so this memo records the call and the candidate IDs.

The call through the Anthropic Python SDK looks like this, trimmed to a smaller schema:

```python
from pydantic import BaseModel

client = Anthropic()


class Payload(BaseModel):
    message: str


class APIResponse(BaseModel):
    status: str
    data: Payload


response = client.messages.parse(
    model="claude-opus-5-6",
    max_tokens=1024,
    output_format=APIResponse,
    messages=[
        {"role": "user", "content": "Write an API response: the order was accepted."}
    ],
)
```

`output_format` receives the Pydantic `BaseModel` class itself. The `model` argument is the value under comparison, and it must be an ID that supports structured outputs.

**Staying within Opus.** Besides the current `claude-opus-5-6`, the supported IDs are `claude-opus-5-5`, `claude-opus-5`, `claude-opus-4-8`, `claude-opus-4-7`, `claude-opus-4-6` and `claude-opus-4-5-20251101`.

**Moving to Fable.** Three IDs support the feature: `claude-fable-5`, `claude-fable-5-1` and `claude-fable-5-2`.

**Moving to Mythos.** Four IDs support it: `claude-mythos-5`, `claude-mythos-5-1`, `claude-mythos-5-2` and `claude-mythos-preview`.

Certain Sonnet and Haiku models support structured outputs as well, but this round of comparison covers only the three families above. Please copy the IDs exactly, including the date on `claude-opus-4-5-20251101`.